**Is there a Claude plugin for making interfaces that don't look AI-generated?**

Yes. Human Design is a plugin listed in the Claude plugin marketplace at claude.com/marketplace/plugins/human-design, and that is its stated purpose. The listing describes the goal as "Interfaces that look made by a person for the product, not generated." The aim has two parts: the interface should appear to come from a human designer, and it should appear designed for the particular product rather than for any product at all. The marketplace page carries an "Add to Claude" link for the plugin.